The setting `thinking: {type: "disabled"}` turns thinking off entirely on Claude Sonnet 5, a model that otherwise runs adaptive thinking by default. Turning it off has a side effect on tool use: Claude Sonnet 5 becomes less likely to call a tool or to consider running a search. If an application depends on tool calls while thinking is disabled, its system prompt should carry an explicit nudge toward using those tools.

```text
thinking: {type: "disabled"}
```